To leave just the 1M-context option in the Claude Desktop on 3P model picker for every model that has one, an administrator turns on a single boolean. Which models qualify depends on the setup: a configured `inferenceModels` entry qualifies by setting `supports1m`, as below, and without a list the gateway's own model list has to mark the model.

```json
[{"name": "claude-sonnet-5", "supports1m": true}]
```

The boolean is `modelPrefer1mContext`, introduced in version 1.28929.0.